"Find and enroll decision-makers at my top 10 target accounts into my Q1 outbound sequence." is a sample request for loading an outreach sequence. "Find me 20 CFOs at Series B fintech companies in the US with over 200 employees." is a sample prospecting request, and "Who is the CEO of Figma?" is a sample contact enrichment request. All three are written in everyday language, and all three come from the Claude plugin marketplace listing for Apollo, the plugin that connects Claude Code and Cowork to Apollo.io.